**Q: Authentication in my Zoom Meeting SDK app for Windows comes back with an error code. A coworker says a wrong system clock can cause that. Is that true, and what else should I look at?**

Your coworker is correct: JWT validation is time-sensitive, so the Zoom plugin's troubleshooting checklist, in Anthropic's knowledge-work-plugins repository, tells you to confirm that the system clock is accurate. It lists four other checks for when `onAuthenticationReturn()` fires with a non-success code:

- The JWT has three parts separated by dots.
- The JWT was generated within the last hour.
- The app's SDK Key and Secret match the ones used to generate the token.
- No firewall is blocking the Zoom domains `*.zoom.us` and `*.zoomgov.com`.